Supported models for Claude Managed Agents event deltas, the beta feature that previews response text during generation, number twenty. Grouped by name, they are:

* **Fable:** `claude-fable-5-2`, `claude-fable-5-1`, `claude-fable-5`
* **Mythos:** `claude-mythos-5-2`, `claude-mythos-5-1`, `claude-mythos-5`, `claude-mythos-preview`
* **Opus:** `claude-opus-5-6`, `claude-opus-5-5`, `claude-opus-5`, `claude-opus-4-8`, `claude-opus-4-7`, `claude-opus-4-6`, `claude-opus-4-5-20251101`
* **Sonnet:** `claude-sonnet-5-6`, `claude-sonnet-5-5`, `claude-sonnet-5`, `claude-sonnet-4-6`
* **Haiku:** `claude-haiku-5-5`, `claude-haiku-4-5-20251001`